**I'm new to this. I built an MCP App on a server running locally. Can it get a tile on the Artifacts page in Claude?**

Not as a local server. Claude lists an MCP App on the **Artifacts** page only when the marked tool belongs to a remote connector. That remote connector must also be one of two kinds: a directory connector with the Verified label, or a custom connector. Connectors installed from a Community listing don't qualify.

For testing, make the server remote and add it to Claude by URL as a custom connector. The tool still needs its global entry point mark (`{ "type": "global" }` in `_meta["openai/ui"].entrypoints`), and your account and organization must meet the remaining conditions.